Most of what a transit app's coding agent does when converting old tests to a new framework is dull: open a file, edit, rerun. Two or three times per job it has to decide how to restructure shared fixtures, and those choices decide whether the job succeeds.

Serial work that is hard only in spots fits the advisor strategy on Claude Platform. A smaller model, the executor, runs the loop and escalates on demand to a frontier model, which is consulted for plans and corrections. Frontier cost therefore scales with how often the executor gets stuck. The developer turns it on by adding the advisor tool, a beta feature, to the request.

An advisor helps only when the executor consults it, so the consult rate needs measuring. The team should also sweep effort on the current model first, since most workloads end there.